**`/api/stream` in the road trip planner quickstart**

`/api/stream` is a thin proxy of a Claude Managed Agents session's SSE (server-sent events) tail in Anthropic's road trip planner quickstart, and it keeps the API key on the server. The browser opens one EventSource on it and owns reconnect. Each connect re-fetches the session's event log first, since the stream is a tail, not a replay, and previews (the live partial events) are never persisted. That habit is how the page resumes: after a reload mid-answer, it renders what streaming rendered.